**`char_location` citations (Claude API)**

`char_location` is the citation type the Claude API returns when Claude cites a plain text document. Such a citation includes `cited_text`, the passage quoted from the document, and `document_title`, which repeats the `title` set on the document block in the request. A document titled "Loyalty Program Details" produced this citation in the Claude Cookbook citations notebook, which uses `claude-sonnet-5-5`:

```json
{
  "type": "char_location",
  "cited_text": "You can check your point balance in your account dashboard or by asking customer service.",
  "document_title": "Loyalty Program Details"
}
```